A frontend developer has built a text box and a send button, and she wonders what "sending" means when the agent runs somewhere else. Anthropic's Research Desk workshop (anthropics/cwc-workshops) answers this in its first exercise. In Claude Managed Agents, a conversation is an event log, and messages are events that get appended to it. Sending a chat message therefore means appending one `user.message` event to the session. In the workshop app, the session belongs to the head of research, the agent the user chats with. The exercise is TODO(workshop-1), a stub in the `sendToHead` function of `src/lib/orchestrator.ts`, and the stub's comment spells out the exact shape to write. It is the first of the two stubs in Act 1, "Say hello"; the second one reads the reply.